**Allow tool call?** is the prompt that replaces the normal input line in the terminal view of `ant beta:sessions connect` (ant CLI 1.32.0 or later). It appears when a tool call in the Claude Managed Agents session is waiting for your approval. Two situations produce it: the call falls under an `always_ask` policy, or it falls under `auto` and the server reaches no determination.